**Q: I'm sending my plugin files to `/v1/organizations/plugins` in a form field called `files`, and they seem to be ignored. What's wrong?**

The part name needs square brackets. Create Plugin in the Claude Plugins API reads only parts named `files[]`, and a part named plain `files` is not read. Every file in the `multipart/form-data` upload uses that same name. With cURL, the pattern for one file is:

```
-F 'files[]=@SKILL.md;filename=skills/review-pr/SKILL.md'
```

Here `@SKILL.md` is the local file being uploaded, and `filename=` gives its path within the Plugin. Add one such part per file, or send a single `.zip` or `.plugin` archive, and make sure the manifest `.claude-plugin/plugin.json` is among the files. The endpoint is available to Claude Enterprise organizations only.